Nobody on a finance team ever picked which Claude model should answer in their Slack channel. Their analyst asks the platform team what decides it.

For a Slack channel set up for Claude Tag, the answer is `settings.model`, a string that is either a model identifier or the name of a model line. The nearest settings level that sets it decides, whether that is the channel or a level above it. When no level sets it, Claude uses the product's default model.

The platform team can read the value with the `anthropic_beta_claude_tag_slack_channel` data source in the Anthropic Terraform provider (public beta):

```hcl
data "anthropic_beta_claude_tag_slack_channel" "finance" {
  id                = var.channel_id
  include_inherited = true
}
```

Because `include_inherited` is `true`, `settings.model` reflects what applies in the channel, and `sources.model` names the level it comes from.